**Re-enabling many Claude Tag channels at once**

Several Slack channels can be disabled for Claude Tag for one shared reason: they take their on/off setting from the **Slack** page. A single change by an Owner or Claude Tag admin restores all of them, so it reaches more than the channel that prompted the complaint. To make it, select the **Slack** row on the **Channels** tab in `claude.ai/admin-settings/claude-tag` and look at the top of the **General** tab. The switch there, **Respond in all channels**, re-enables each channel that inherits from that page.